`max_uses`, `max_tokens` and `caching` are not options of the advisor in Claude Managed Agents. There the advisor, a model that the session's primary thread consults for guidance, is set in the agent's `multiagent` block like this:

```
"advisor": {"type": "enabled", "model": ...}
```

The Messages API differs: its advisor tool, of type `advisor_20260301`, does accept `max_uses`, `max_tokens` and caching options. Both forms of the advisor are in beta.